**Investment memo prompt for Claude**

The investment memo prompt is the final step of Claude's single-company memo workflow, sent after data has been retrieved and analyzed. An example for Microsoft reads:

"Create a 2-page investment memo for Microsoft including: executive summary with investment recommendation, business overview with segment analysis, financial performance highlighting the trends we identified, valuation using fair value compared to current price, and key risks. Format as a Word document."

The resulting memo synthesizes all the previous analysis into a structured document.